**I maintain a wrapper that calls Claude across several clouds, and I'd love to avoid a per-platform switch for the fallback credit beta. Is there one header that works everywhere?**

Yes: use `fallback-credit-2026-07-01`. Every platform with fallback credit accepts it, and each also accepts the earlier-dated `fallback-credit-2026-06-01`. That covers the Claude API, Claude Platform on AWS, Amazon Bedrock, Amazon Bedrock (bedrock-runtime), both the Anthropic managed and Google managed versions of Claude Models on Google Cloud, and Microsoft Foundry.

Fallback credit is the Messages API beta in which a refusal returns a token that lowers the bill for a retry on another model. Put the header on the first request and on the retry. Supported models still differ by platform, so one header doesn't mean one model list.